Turning off the auto mode classifier's review of shell commands in Claude Code plan mode works when the `false` comes from managed settings or from `--settings`. A `false` in `~/.claude/settings.json` or `.claude/settings.local.json` can do the same, with two exceptions. Cloud sessions may disregard it, and it doesn't count when an option such as `--setting-sources` excludes that file, an exclusion that takes effect in Claude Code v2.1.314 or later. The key in question is `useAutoModeDuringPlan`, whose scope is user, local or managed settings.